**Who owns certificate expiry on an MCP tunnel, us or the platform? I need to put a name on the ticket.**

Put your own team's name on it. For MCP tunnels on Claude Platform, currently in research preview, the operator of a Docker Compose deployment has to monitor when the server certificate expires and renew it before that date arrives.

If you installed with programmatic access, where the setup component authenticates through Workload Identity Federation, renewal is one command. Change into the `mcp-tunnel/` deployment directory and run:

```bash
docker compose run --rm setup renew-cert --output=dir:/data
```

Deployments installed manually have no `setup` service, so they renew by signing a new server certificate with their existing CA using `openssl`.